**Q: I added `mail.delete` to `disabled_features` in our Claude for Outlook manifest. Some people got the add-in from the store. Once I upload the file, they're covered too, aren't they?**

They aren't. The setting affects only the add-in installed from the edited manifest file, so a store installation doesn't pick it up. Remove any deployment from the store, and turn off store installs for your users.

To roll out the edited file, first raise the number in its `<Version>` element if you have deployed this manifest before. Then upload it in the Microsoft 365 Admin Center. Once the update reaches Outlook, ask Claude to delete a test email, and it should reply that an administrator has turned off deleting.